**Q: Surely `thinking` is portable across Anthropic's products? I planned one shared config object for the Messages API, OpenAI SDK compatibility and Claude Managed Agents.**

A single object won't work in all three places. Suppose it holds the setting for adaptive thinking, in which Claude determines whether and how much to think:

```json
"thinking": {"type": "adaptive"}
```

On the Messages API, a model such as Claude Sonnet 5.5 accepts this. Through OpenAI SDK compatibility, `"adaptive"` returns a 400 error. In Claude Managed Agents, an agent has no `thinking` field to receive it. Managed Agents chooses the configuration: adaptive thinking, except on Claude 4.5 models, which get extended thinking with a fixed token budget that you can't change.

Apply the object to Messages API calls, give the compatibility path its own settings, and leave thinking out of agent definitions.